**Stop before a plan replaces a grant**

A Terraform plan that wants to replace one of the grants on your Google Cloud bucket for Claude's customer-owned storage (Enterprise Frontier Safeguards, beta) must not be applied. Look for the grant in Google Cloud first. Finding it means you run `terraform untaint` with its address. Not finding it means you run `terraform state rm` with its address, followed by another apply. The plan text that marks this case reads "is tainted, so must be replaced."